**A `null` value doesn't reveal whether Claude is on**

A Slack channel whose stored `enabled` value is `null` inherits whether Claude is turned on, so the channel's `settings` object, which holds only what the channel itself stores, leaves the question open. Each setting follows its own inheritance rule and has its own values and limits, which makes guessing unreliable. Seeing what applies and the origin of each setting is the purpose of auditing Claude Tag settings through the Claude Tag API (beta, Claude Enterprise only).